**It printed "Added ..." so my MCP server is connected, right?**

Not necessarily. In Claude Code, the `Added ...` line from `claude mcp add` or `claude mcp add-json` confirms one thing: the configuration was written. Whether Claude Code can reach the MCP (Model Context Protocol) server is a separate check:

```bash
claude mcp get <name>
```

Run that with your server's name to see if the connection succeeded. If writing the configuration goes wrong, you won't get the `Added ...` line. The command prints a `was not saved` message or a `may not have been saved` message in its place.